Nothing changes for an **Admin** or a **User** in claude.ai when a custom role with **Can view** or **Can manage** for Security posture is assigned to their group: that custom role still gives them no access to the Security posture page. The thing to inspect is the member's role type on the Members page. Custom roles open the page only for a member whose role type there is **Custom**.